Some of the savings numbers for a veterinary visit-summary tool came from usage logs, and others were worked out by reading the code. In the developer's notes they all look equally solid, and her manager can't tell which to trust.

A Claude API cost-optimization report, as produced by `/claude-api cost-optimize`, handles this with fixed columns in its ranked shortlist:

```
Lever | Type (free win / tradeoff) | Savings ceiling | Data source (measured / usage logs / code estimate)
```

Type separates free wins, which lower cost without lowering output quality, from tradeoffs, which exchange cost for intelligence. Data source shows how each figure was obtained. The savings ceiling is expressed in the unit tier that the available data supports, so a row claims no more than its evidence allows. The table is captioned "ranked by savings ceiling, not application order".